**Q: Mixed fleet of Macs and Windows laptops, one Claude Desktop on 3P config. The credential helper path obviously differs. Two configs?**

One configuration covers both. Set `inferenceCredentialHelper` to the macOS and Linux path of the helper, the executable that prints the inference token, and set `inferenceCredentialHelperWindows` to the Windows path, for example `C:\Program Files\Corp\cred-helper.exe`:

```json
{
  "inferenceCredentialHelper": "/opt/corp/bin/corp-cred-helper",
  "inferenceCredentialHelperWindows": "C:\\Program Files\\Corp\\cred-helper.exe"
}
```

Windows devices run the Windows executable with the same arguments, timeout, cache time, and environment variables as the main helper. Devices on macOS and Linux ignore `inferenceCredentialHelperWindows` and run the path in `inferenceCredentialHelper`.